Can Claude be pointed at a quick internal prototype with no login? A developer at a concert ticketing company asks this about a seat-map server, and also wonders how users would sign in later, since the company's login service isn't reachable from outside.

For an MCP (Model Context Protocol) tunnel in Claude Enterprise, routes, which map names to internal servers, should point only to MCP servers that require OAuth. The seat-map prototype therefore gets OAuth before it gets a route. The only other valid target is the MCP server's authorization server, and only when sign-in needs it.

The authorization server needs its own route for OAuth sign-in through the tunnel in two cases: it is inside your network, or its source-IP allowlist blocks Anthropic. The ticketing company's login service is internal, so the developer plans two routes, one for the seat-map server and one for the authorization server.